For tidiness, Anders made his company's Claude Code launcher start from a clean environment and forward only a few options he recognized. Resuming host-saved sessions with `/resume` in Claude Desktop shows no error, so he assumes nothing important was lost.

A missing error proves little, because Claude Desktop can't always tell when a launcher drops options or variables. A corporate launcher, the program on an SSH host that starts Claude Code, must pass on every option and environment variable it receives when it is used for `/resume` on Amazon Bedrock. The only exception is the credential that the launcher sets. Some of those values hold the session to Amazon Bedrock, and they keep the engine from using a system prompt or tool definitions recorded in the session file. Anders removes his filter and forwards everything else unchanged.